An acceptance test for a tabletop game master assistant insisted that every refused turn be answered by a backup model. Some runs of long campaigns, each continued on a message thread, ended in a refusal anyway.

The assumption in the test is too strong. Server-side fallback, which lets the API retry a refused request on the models in `fallbacks`, is a beta (header `server-side-fallback-2026-07-01`) on the Claude API and Claude Models on Google Cloud (Anthropic managed). On a message thread, the API might skip a fallback model, so listing a model doesn't guarantee that it runs.

The test and the app should check what happened on each turn. A `fallback_message` entry in `usage.iterations` shows that a fallback model ran, the top-level `model` names the model that produced the returned message, and the game needs a path for turns whose `stop_reason` is `refusal`.